# A playbook that updates with use

In the commercial-legal plugin of Anthropic's claude-for-legal repository, the practice profile is the file holding a team's playbook: its standard positions, fallbacks and escalation rules. The plugin's `cold-start-interview` skill closes with a note telling users that this profile improves as they work, and it describes several routes by which that happens.

The first route is noticing. When a skill's output feels off, the note says the cause is usually a position that needs tuning, and that the output will identify which one. The user can then say "update my playbook to prefer X" or "change my escalation threshold to Y", and the relevant skill writes the change.

A second route runs through the `playbook-monitor` agent, which watches for patterns. A deviation is a term that departs from the playbook. When a proposed one exceeds the user's authority, `/commercial-legal:escalation-flagger` routes it to the right approver with a drafted ask. If the user approves the same deviation five times, `playbook-monitor` proposes revising the playbook to match real practice. Pending updates flagged by the deviation monitor are approved or rejected through `/commercial-legal:review-proposals`.

Manual control remains available. The profile is plain text at `~/.claude/plugins/config/claude-for-legal/commercial-legal/CLAUDE.md` and can be edited directly. Running `/commercial-legal:cold-start-interview --redo` repeats the whole interview, `--redo <section>` revisits a single part, and `--check-integrations` re-checks what is connected.

The skill's note sums up the expected progression in its own words: "Ten minutes of setup gets you a working profile. A month of use gets you one that reads like you wrote it yourself."